A video game publisher resends a huge lore document with every line of dialogue it drafts, and it is also prototyping an agent that checks quests for continuity errors. Both run through Claude Models on Google Cloud (Anthropic managed). The lead engineer asks whether reusing that repeated text is fully released or still in testing.

The feature is prompt caching, which resumes from a repeated prompt prefix, and its status depends on the API. On the Messages API it is Available for all models, and the dialogue tool opts in with `cache_control` at the top level or on blocks. On Managed Agents it is Beta for all models and always on, with a 5-minute default lifetime.

The same two statuses hold on the Claude API and on Claude Platform on AWS, so moving between these three platforms leaves the answer unchanged.